**Passing command-line flags to Claude Code in a workflow**

Flags for the Claude CLI, such as `--allowedTools` for listing permitted tools or `--max-turns` for limiting conversation turns, can be set from a GitHub Actions step that uses the Claude Code Base Action. The step forwards them to the CLI directly when they are placed in the `claude_args` input. A single flag fits on one line, as in `claude_args: '--allowedTools "Bash(git:*),Read,Glob,Grep"'`, and several flags can be written as a multi-line YAML value:

```yaml
- name: Run Claude Code with limited turns
  uses: anthropics/claude-code-base-action@beta
  with:
    prompt: "Your prompt here"
    claude_args: |
      --allowedTools "Bash(git:*),Read,Glob,Grep"
      --max-turns 5
    anthropic_api_key: ${{ secrets.ANTHROPIC_API_KEY }}
```